**Tracking tokens, tool calls and status during a workflow**

To show token use, tool-call counts and elapsed time for a Claude Code dynamic workflow from Python, read the updates that the Agent SDK (0.2.90 or later) streams every few seconds. The values sit under `total_tokens`, `tool_uses` and `duration_ms` in the `usage` dict of each `TaskProgressMessage`. For a status and a short description, such as a failure report, look at `status` and `summary` on a `TaskNotificationMessage`.

```python
if isinstance(msg, TaskProgressMessage):
    print(msg.usage.get("total_tokens", 0), msg.usage.get("duration_ms", 0))
elif isinstance(msg, TaskNotificationMessage):
    print(msg.status, msg.summary)
```